Whether Anthropic has verified who publishes a plugin can be read from the developer tier field on a Claude marketplace listing. When that field says Verified, the plugin comes from a developer whose identity Anthropic has confirmed. Among the plugins carrying this tier is Salesforce Development, the plugin for building Salesforce apps and agents with metadata, Apex, deploy/retrieve, security and reporting tools.